**What do I have to pass to the decorator when registering a FastMCP tool, if I want to satisfy the mcp-builder skill's checklist?**

Pass both `name` and `annotations`. FastMCP, the high-level framework in the official MCP Python SDK, registers tools with the `@mcp.tool` decorator, and the Tool Configuration checklist in Anthropic's mcp-builder Python MCP guide requires those two arguments on every tool:

```python
@mcp.tool(name="tool_name", annotations={...})
async def tool_function(params: InputModel) -> str:
    # Implementation
    pass
```

Supplying annotations is only half of the job, since a second checklist item requires them to be set correctly. It names four: `readOnlyHint`, `destructiveHint`, `idempotentHint` and `openWorldHint`. Before finalizing the server, go through each tool and confirm that the values match what it does.